# Team convention: client names for Claude Platform on AWS in a multi-language monorepo

**Why this convention exists.** The Anthropic SDK supports Claude Platform on AWS through a client called `AnthropicAWS`, but most languages spell it their own way. Searching a repository for one spelling misses the others. The client is in beta.

**Spellings to use and to search for.**

| Language | Client |
| --- | --- |
| C# | `AnthropicAwsClient` |
| Go | `anthropicaws.NewClient()` |
| Java | `AwsBackend` |
| PHP | `Anthropic\Aws\Client` |
| Ruby | `Anthropic::AWSClient` |
| Rust | `aws::Client` |
| TypeScript | `AnthropicAws` |

Capitalization varies: TypeScript, C#, Java, and PHP write `Aws`, Ruby writes `AWS`, and Go and Rust use lowercase.

**What stays the same in every language.** The base URL is `aws-external-anthropic.{region}.api.aws`, and the API surface is the Claude API, with paths shaped as `/v1/{endpoint}`. A service authenticates with AWS IAM (SigV4) or with a Claude Platform on AWS API key. Beta features pass through with `anthropic-beta` headers, although some feature limitations apply.

**Network path.** Services that run inside a VPC can connect to the Claude Platform on AWS endpoint through AWS PrivateLink, which is supported.

**Wording in service documentation.** Describe the dependency as operated by Anthropic. AWS supplies authentication, IAM-based access control, and billing through AWS Marketplace, while Claude models run on Anthropic-managed infrastructure.